Three experimental features are switched on in a crop-advisory app, yet on Claude Models on Google Cloud (Google managed) only one seems active. The app's HTTP helper writes a separate header line for each feature.

That helper is the cause. Claude Models on Google Cloud (Google managed) reads just one `anthropic-beta` header, the header that names beta features, and ignores any others. Betas placed in the ignored headers never take effect. The fix is a single header with the names joined by commas:

```http
anthropic-beta: feature1,feature2,feature3
```

The same form is how to send several betas on Claude Platform on AWS, Claude Models on Google Cloud (Anthropic managed) and Claude in Microsoft Foundry, so one helper can serve all four platforms. If a feature is still missing afterwards, the team should check support, as not every platform accepts every beta.